**What to check before each Zoom Contact Center release**

Four flows deserve validation with each release of a Zoom Contact Center integration. One is launch and initialization, another is engagement events, a third is the opening and closing of channels, and the last is rejoin, which is listed for mobile. These four are called the critical flows in the versioning and compatibility notes of the Contact Center skill, which belongs to the partner-built Zoom plugin for Claude in the anthropics/knowledge-work-plugins repository.